The `tres-asset-balance-validation` skill of the TRES Finance plugin for Claude Code matches native tokens in multi-chain wallets per chain first. For each TRES native token balance, it uses the balance's platform to find the DeBank entry with the same symbol and chain. Its example is a wallet with 0.00956 ETH on Ethereum and 0.001168 ETH on Arbitrum, which should yield two comparison rows, one matched to DeBank's `chain: "eth"` entry and one to `chain: "arb"`.